**Q: I'm not a developer, and someone told me I can make a voice agent on Vapi just by chatting with something called Composer. If so, can it change things without asking me?**

You heard correctly. Composer is Vapi's Claude-powered AI agent, and it lets anyone build and configure voice agents through natural-language conversation. You type what you want, and Claude picks and invokes the right tools from a suite that mirrors the full Vapi API, streaming the results back to you. Any action that mutates state, meaning one that changes something, goes through an approve/deny flow, so you get to accept or reject it. The conversation is a multi-turn loop, and it persists across sessions.